Whether a prior consent is likely to be a direct precedent, or whether outside counsel would be prudent, is decided before Claude looks for precedent. Every board action is sorted into either "Routine — direct precedent likely" or "Review flag — major one-off, outside counsel prudent", and the precedent search follows only afterward. This two-way sort comes at the end of Step 1 in the written-consent skill, which belongs to the corporate-legal plugin in Anthropic's claude-for-legal repository.